The postmortem-report skill belongs to "Ship Your First Managed Agent", a workshop sample in Anthropic's anthropics/cwc-workshops repository on GitHub. The workshop is set in a fictional e-commerce stack, and the skill records how that stack's SRE team writes a postmortem PDF. Its front matter states when the agent should use it:

```
---
name: postmortem-report
description: How the SRE team writes a postmortem PDF. Use this whenever asked for a postmortem, an incident report, a write-up to share, or a PDF of what happened.
---
```

The skill's file is `ship-your-first-managed-agent/skills/postmortem-report/SKILL.md`.